Sam, a student writing his first AI tool server, renamed a function. A client still asks for the old name, and Sam has been replying with a normal-looking text result that says "no such thing."

The Model Context Protocol (MCP), specification version 2026-07-28, treats this as a protocol error. Protocol errors indicate issues with the request structure itself, which models are less likely to be able to fix. They cover an unknown tool, malformed requests that fail to satisfy the CallToolRequest schema, and server errors. An MCP server returns them as standard JSON-RPC errors, with an `error` object holding a `code` and a `message`:

```json
{
  "jsonrpc": "2.0",
  "id": 3,
  "error": {
    "code": -32602,
    "message": "Unknown tool: invalid_tool_name"
  }
}
```

The other mechanism, the tool execution error, goes in a tool result with `isError: true`. It is meant for API failures, input validation errors and business logic errors.